Leo, a sales trainer, logs in to Claude from PowerPoint, and the browser page reads "Signed in as" instead of naming his employer.

During sign-in to the Claude for Microsoft 365 add-in, the page should show "Authorizing for" with the organization's name. Another organization's name, or "Signed in as" in its place, means the browser is signed in to another Claude organization or a personal account.

Leo selects "Switch organization", picks his employer's organization, and only then selects "Authorize". If he can't switch, he selects "Decline", logs out of claude.ai in that browser, and logs in again with his work Claude account. His admin invites or provisions that work account when switching isn't possible.

Had he already selected "Authorize", he would start over with "Logout" in the add-in, which permanently deletes his saved Outlook conversations, writing style, and what Claude has learned about his writing.